**A 2,000-pixel screenshot and the old rescaling math**

A screenshot 2,000 pixels on its long edge exceeds the 1,568-pixel limit of Claude Opus 4.6, 4.5 and 4.1 but sits under the 2,576-pixel limit of Claude Opus 5.6. The visual token limit moves too, from 1,568 to 4,784. If your code rescales points or bounding boxes with the older numbers, the coordinates can come out wrong, so switch to the higher ones. The new limits belong to high-resolution image support, which is automatic on Claude Opus 5.6.